Editing is one of the four end-to-end testing activities named in a Claude marketplace plugin's tagline, and six listed tools carry the word edit. Steps appear in edit_mabl_flow_steps and edit_mabl_test_steps, and test metadata appears in edit_mabl_test_metadata. Plans, environments and data tables appear in edit_mabl_plan, edit_mabl_environment and edit_mabl_data_table. The plugin that lists them is mabl, the MCP server for the mabl product.